Having more than one browser connection open at once is supported by a plugin in the Claude marketplace that controls web browsers through the Model Context Protocol (MCP) using Chrome DevTools. That plugin is Kapture Browser Automation, whose listing counts multiple simultaneous browser connections as one of its key features.